**What share of our Claude API input tokens comes from the cache?** *I looked at the output token rate limit chart in the Console and found nothing about caching.*

You were one chart away. On the Claude Console's Usage page (platform.claude.com/spending/api-usage), open **Rate Limit - Input Tokens**. It includes the cache rate, which is the percentage of your input tokens read from the cache. The **Rate Limit - Output Tokens** chart covers hourly maximum output tokens per minute and your output limit.

Next to the cache rate, the input chart shows your hourly maximum uncached input tokens per minute and your current input tokens per minute rate limit. These metrics are given per rate limit, for example for each model, so you can see where caching rates have room to improve.